`anthropic-sdk-python`, `anthropic-sdk-typescript` and `anthropic-sdk-go` are GitHub repositories under `anthropics` that contain the SDK workers for self-hosted Claude Managed Agents (beta). The worker code serves as a reference when you implement your own worker on the Environments Work endpoints. In the Python repository it lives at `src/anthropic/lib/environments`, in the TypeScript repository at `src/lib/environments`, and in the Go repository at `lib/environments`.